**Lab exercise: complete the `str_replace` branch in Python**

*Background.* With the text editor tool (`str_replace_based_edit_tool`, type `text_editor_20250728` on Claude 4 and later models), Claude sends a `str_replace` command holding `old_str` and `new_str`, and your application makes the edit. The match is exact. Your code must either establish that the old text appears a single time or report an appropriate error.

*Task.* Write `safe_replace(file_path, old_text, new_text)` so that it touches the file only for a unique match and cannot be left with an empty file because of invalid Unicode.

*Model solution.*

```python
def safe_replace(file_path, old_text, new_text):
    with open(file_path, "r", encoding="utf-8") as f:
        content = f.read()

    count = content.count(old_text)
    if count == 0:
        return "Error: No match found"
    elif count > 1:
        return f"Error: Found {count} matches"
    else:
        new_content = content.replace(old_text, new_text)
        with open(file_path, "w", encoding="utf-8", errors="replace") as f:
            f.write(new_content)
        return "Successfully replaced text"
```

*Marking notes.*

- Counting comes before replacing, and `content.replace` runs only when `count` equals 1.
- The write passes `errors="replace"`, which substitutes `?` for invalid Unicode. Solutions that omit it risk an error during the write, and that error would leave the file empty.

*Extension.* Send both failure cases back to Claude as a `tool_result` block with `"is_error": true`, using fuller wording. When three locations match, a fitting message is "Error: Found 3 matches for replacement text. Please provide more context to make a unique match." When nothing matches, use "Error: No match found for replacement. Please check your text and try again."